A medical coding specialist is reviewing a draft letter layout and asks how the procedure codes, diagnosis codes and dates will actually appear once the blanks are filled. The layout is a template for the Prior Authorization Review skill in anthropics/healthcare.

```
Date: [DATE]
Date of birth: [DOB]
Procedures: [CPT_CODES]
Diagnoses: [ICD10_CODES]
Policy: [POLICY_ID] [POLICY_TITLE]
```

The skill replaces each bracketed placeholder automatically. `[CPT_CODES]` becomes a comma-separated list of CPT/HCPCS procedure codes, and `[ICD10_CODES]` becomes a comma-separated list of diagnosis codes. `[POLICY_ID]` gives the coverage policy's identifier and `[POLICY_TITLE]` gives its title. `[DATE]` is the current date and `[DOB]` is the date of birth, both written in MM/DD/YYYY format. All six placeholders are available in approval, denial and pend letters.